**Our analysts run Claude Desktop against Vertex AI and we have a service-account key as a JSON file. Which setting points the app at it, and what happens if I skip it?**

In the managed configuration of Claude Desktop on 3P (the third-party deployment of the desktop app), the Vertex key you want is `inferenceVertexCredentialsFile`, shown in the app as "GCP credentials file path". It is a string, available since version 1.2581.0, and it takes the full path to the service-account JSON file. Leave it unset and Claude Desktop uses Application Default Credentials instead. The key is labeled "Consent required", so a path that a bootstrap server delivers by default waits for the user's approval, unless machine-scoped device management set that server's address.